**Claude apps gateway: version and operating system requirements**

Claude apps gateway ships inside the `claude` binary and requires Claude Code v2.1.195 or later in two places: the machine that runs the gateway server and every developer's machine. Running the update command fetches the latest release:

```bash
claude update
```

As for platforms, the gateway server runs only on the native Linux binary. macOS works for local development, while Windows isn't supported as a server platform.